Haruto maintains an older Japanese accounting application. He asks Claude Code to replace a configuration file completely with a new version. The same request worked on a dozen other files, but on this one the operation is refused. The file happens to be saved in Shift-JIS.

The tool involved is Write, which Claude Code uses to create a new file or to overwrite an existing one with the full content provided. It is the tool for whole-file output, while the Edit tool makes targeted changes. Write has an exception for text encoding: it refuses to overwrite some files that aren't UTF-8, and Shift-JIS text is one such case. When a whole-file overwrite is refused in a legacy codebase like Haruto's, the file's encoding is worth checking.